**Decision guide: should a long tool-use workflow run with SDK-based context compaction?**

Context compaction condenses an agent's conversation into a summary when token usage exceeds a configurable threshold. In Python, the Anthropic SDK (0.74.1 or later, on Python 3.11 or higher) offers it through the `compaction_control` parameter. Four questions help with the choice.

**Which model runs the task?** With Opus 4.6, server-side compaction is recommended because it manages context automatically with no SDK-level configuration. Choose the SDK-based version for an older model, or to have a different, cheaper model write the summaries.

**Does input grow with every item handled?** A queue of tickets is the typical case. Without compaction, input accumulates to 100k+ tokens as tickets are added. With it, input tokens reset after each compaction and remain bounded.

**Do tool results pile up quickly?** In the Claude Cookbook support workflow of November 24, 2025, the context reset by itself once several tickets had generated 5k+ tokens of tool results.

**What result has been shown?** In that demo the agent took all 5 tickets through 7 steps each (fetch, classify, research, prioritize, route, draft, complete) and never hit a context limit. It needed 26 turns, during which compaction fired twice.

| Metric | Baseline | With compaction |
|---|---|---|
| Input tokens | 204,416 | 82,171 |
| Output tokens | 4,422 | 4,275 |
| Total tokens | 208,838 | 86,446 |

The difference was 122,392 tokens, a 58.6% reduction, for that one run. The cost to weigh is that only the summary survives a compaction, and the detailed earlier history is cleared.